One extra turn is the price of a large cut in baseline context usage for a tool-heavy agent on Claude Platform. That turn is spent looking up a tool whose definition was not loaded at the start, and it delays the work slightly. The feature that makes this exchange is tool search, which brings tool definitions into the context window on demand.